Package installation went through without complaint for a .NET team whose hotel front-desk assistant uses Claude to draft guest replies. They raised the main Anthropic library to its newest major version, left a companion package at its old version, and now see failures only once the program is running.

In the C# SDK, `Anthropic` 13.0.0 is the first version to use Claude API version `2026-10-21`. An earlier version of a companion package still installs next to 13.0.0, which explains the clean install, but it can fail when it runs.

The companions are `Anthropic.Bedrock`, `Anthropic.Vertex`, `Anthropic.Foundry`, `Anthropic.Aws`, `Anthropic.GoogleCloud` and `Anthropic.Mcp`. Version 1.0.0 of each needs `Anthropic` 13.0.0. The team's project references `Anthropic.Mcp`, so they move it to 1.0.0 in the same upgrade as the main package, and would do likewise for any other companion on that list.